One level down per specified toxicity, a stated cap on reductions that is typically 2-3 levels, no return to a higher dose after a reduction, and a permanent stop when toxicity recurs at the lowest level: these rules govern how a drafted drug protocol handles dose reduction. Claude applies them when writing Section 6.2 for interventions that need dose modifications. They come from `references/03-protocol-intervention.md`, the Step 3 intervention file of the clinical-trial-protocol skill in Anthropic's anthropics/healthcare repository.